**Q: Is 64k output tokens enough headroom per agent turn, or do Claude models go past that?**

In Anthropic's internal repository-task runs, where a plain Claude API agent loop had a 128,000-token output cap, 64,000 tokens covered almost every turn. Claude Opus 5.5 never went past it; its longest turn came to roughly 61,000 tokens. Claude Fable 5.1 exceeded 64,000 tokens on 2 turns out of 14,331, one of which reached the 128,000 cap. Claude Fable 5.2 exceeded it on 7 of 17,750, counting turns from attempts that were canceled and run again. These counts describe one repository-task set, so your own workload's longest turns may differ.